**Worked example: personas that grow over several weeks**

A product marketer wants to understand why feature adoption is mixed. Expecting more research to arrive later, she works inside a Claude Project. A Project acts as a persistent workspace: through Project Knowledge and Memory, it keeps uploaded files, previous work and ongoing decisions available across all of its conversations.

She uploads interview transcripts and survey responses and enables access to HubSpot and Intercom. Her prompt first states what she wants to learn: "Figure out what types of customers we have based on their actual behavior and problems." It then asks for journey maps that show where people struggle, delivered as a professionally designed interactive artifact with each persona's goals, frustrations and actual quotes. It ends by asking Claude to analyze thoroughly, outline carefully and validate its work.

Claude works through the Intercom conversations, HubSpot deal notes, transcripts and survey responses and returns a persona explorer showing three customer types. She clicks between the personas, steps through each journey from first contact to daily use, and reads the pain points and customer quotes attached to every stage.

Her next question concerns priorities. She asks which segment would be the biggest revenue opportunity if the product experience were optimized for it, and has Claude walk through the specific product changes that this would take.

Weeks later, a new round of interviews comes in. She adds them to the same Project and opens another conversation there. Claude still has the original research to draw on, so the personas develop from the earlier context and do not start over.